Where should the click go? A developer of a sheet-music library has styled a control for entering with a Claude account, and is searching for an Anthropic address to use as the link target. With Claude Platform OAuth, the target is on her own server: the `href` of the Claude sign-in button points to the route in the application's back end that starts the sign-in. Anthropic's sample uses `/auth/claude`:

```html
<a class="claude-button" href="/auth/claude">
  <!-- inline Claude logo SVG -->
  Sign in with Claude
</a>
```

That path is a sample value. If the library's back end starts the sign-in at a different route, she puts that route in the `href`. Claude Platform OAuth is in beta, so endpoints, parameters and behavior can change, and it might not be suitable for production use.